**Client-side refusal fallback middleware: three rules on scope**

The client-side refusal fallback middleware (beta) in the Claude SDKs retries refused requests on other models, within these limits:

- It acts on Create a Message calls made through the beta namespace.
- Streaming and non-streaming versions of that call are both handled.
- An error on the first request isn't retried and comes back in the usual way.

Every other call, including Create a Message outside the beta namespace, passes through untouched. Only `stop_reason: "refusal"` starts a retry.